**Both cache fields at zero in `$.model.complete` usage**

`usage.cache_creation_input_tokens` and `usage.cache_read_input_tokens` both staying at zero, on calls the model answered, means a Claude Code mod's request wasn't cached at all. Check four causes:

- The prefix (the request's start, up to the breakpoint) is under the model's minimum length. The API reports no error for this.
- A `DISABLE_PROMPT_CACHING` variable applies to the model, so Claude Code strips the breakpoints and the text goes uncached.
- A gateway drops `cache_control` yet returns success.
- Another mod rewrites the start of the text, so Claude Code sends it with no breakpoints.